# Version notes: which Claude Code errors depend on the release you run

Several Claude Code request errors behaved differently in earlier releases. Knowing your version narrows the cause.

**Before v2.1.206: expired login.** A claude.ai login that had expired and could no longer be refreshed made every model fail with `There's an issue with the selected model`. On those versions, run `/login`.

**Before v2.1.281: overlong tool call name.** A tool call with a name above 200 characters remained in the history, and the API refused every request that re-sent the conversation with `tool_use.name: String should have at most 200 characters`. `/compact` and `--resume` failed too. Run `claude update`, then resume, and the newer version repairs the name while loading the transcript.

**Before v2.1.292: overlong MCP tool name.** Claude Code sent MCP (Model Context Protocol) tools whose full name exceeded 128 characters, and every request containing one failed with `API Error: 400 ... tools.N.custom.name: String should have at most 128 characters`.

**Before v2.1.300: invalid tool schema.** After the API rejected a tool's `input_schema`, Claude Code didn't retry without that tool's parameters, so the error repeated on each request that included the tool. Run `claude update` in your shell.

**Before v2.1.304: tool search behind a gateway.** Tool search was off behind an LLM gateway unless `ENABLE_TOOL_SEARCH` turned it on. Claude Code now sends `defer_loading` tool fields and `tool_reference` blocks by default, along with the `anthropic-beta` header that enables them. If `ANTHROPIC_BASE_URL` points at a gateway and every model fails with the selected-model error, verify that the gateway and its upstream accept those fields.